**Q: I'm adding a Node-only subpath to anthropic-sdk-typescript. What has to be registered, and what happens when browser code uses it?**

The repository's CLAUDE.md lists what a new Node-only subpath needs:

- an entry in the `browser` field;
- an entry in the hardcoded list in `scripts/utils/postprocess-files.cjs`;
- runtime and type-level parity tests, like `tests/tools/node-browser-stub.test.ts`.

On the browser side, the SDK has hand-written browser shims. Every value export of such a shim throws an error with this message, where `<exportName>` stands for the name of the export:

```
<exportName> requires Node.js or a Node-compatible runtime
```